**Does the ticketing host need to be listed twice?**

A concert venue's developer has just given Claude a password-protected connection to the box office system. His checklist says every outside host must also be permitted by name, so he starts drafting a second rule for the same host.

That second rule is unnecessary for those calls. In Claude Tag, a domain entry is a rule in a Bundle that allows or blocks Claude's network requests to named hosts. Requests that a credential matches need no domain entry.

The deciding question is whether the service asks for a secret. When it requires a key or password, as the box office system does, add a credential instead of a domain entry. An allow entry suits a service with no credential, such as a status API. Domain entries are managed through the Claude Tag API, which is in beta and limited to Claude Enterprise organizations.